Approval comes first and storage second when a customer keeps their own safety data bucket and encryption key. The company that serves Claude takes the customer through onboarding until Anthropic approves, and afterward sets up that customer's bucket and key. Eligibility is mandatory for this customer under Enterprise Frontier Safeguards (EFS), in beta for customer traffic. It makes no difference whether the product is promptable (open-ended prompts in, open-ended output back) or non-promptable.